Overnight, an agent migrates a game studio's old test suite file by file. The developer's safeguard is a script that kills the job at a spending threshold, which leaves work half finished because Claude never knew a limit was coming.

A task budget in the Claude API fits better, since it is a budget that the model sees and paces itself to. The script's limit is invisible to the model, while a task budget is visible to it.

The feature uses a beta header and has a list of supported models, so the studio should confirm its model is on that list. Before choosing a size, the developer needs to know what the budget counts and what happens when it runs out. Both are documented here:

```bash
curl https://platform.claude.com/docs/en/build-with-claude/task-budgets.md
```